**Q: I only have the free version of Claude. Can I still get a copy of my data, and will the PDFs I uploaded be in it?**

You can get a copy, but the PDFs won't be included. Claude data exports are open to individual users on the Free, Pro, Max, and Ultra plans, so a paid subscription isn't required. An export holds your conversation data and the user data for your account. If you have shared any voice recordings with Anthropic, those are part of it too. What it leaves out is the original files you uploaded, so keep your own copies of those PDFs somewhere else.